**Request to the mail team: what our self-hosted Managed Agents server needs from you**

We run Claude Managed Agents on our own server, and its risk detection feature emails us when a daily check finds new high-risk agent sessions. Four things about your mail server decide whether those emails go out. For each one, we list the error that our server log shows when it's missing.

**STARTTLS.** Please give us a server and port that offer STARTTLS. Without it, our log reports `the server does not offer the upgrade`, and we'd have to switch to a mail server or port that does offer it.

**Sign-in method.** Please turn on `PLAIN` or `LOGIN` sign-in. Either one is enough. The message `the server offers no sign-in form this sender can use` is cleared by enabling one of them on your side.

**Certificate issuer.** Tell us who signed the mail server's certificate. If our server doesn't trust that authority, we see `the certificate is signed by an authority this host does not trust`. There are two ways out. You can use a certificate from an authority that our server trusts, or, if the issuer is our company's own certificate authority, we can set our server up to trust it.

**Certificate names.** Send us the names on the certificate. We put one of them in our `mail.host` setting. If we enter an alias that the certificate doesn't list, the log shows `the certificate is not valid for the configured host`, and we fix that on our side by changing `mail.host` to a listed name.